Directories called `node_modules`, `bower_components`, `site-packages`, `pods`, `carthage`, `godeps`, `deps`, `vendor`, `external`, `extern`, `contrib`, `third_party`, `third-party` or `thirdparty` count as third-party code for review instruction purposes. When a `REVIEW.md` is placed in or beneath one of them, Claude Code's Code Review skips the file. To have changes there checked, write the checks in the root `REVIEW.md` or in a parent subdirectory's `REVIEW.md` that Code Review does read.